A spreadsheet kept by hand at a film production company lists the Claude team groups that a script looks up every Monday. This week three lookups came back as missing, and the developer's habit has been to email managers asking whether anyone removed something.

The Claude Compliance API can answer that directly. When an organization, role or group endpoint returns a 404 `not_found_error`, such as `Group not found.`, the fix has two steps. First, check the ID against the matching list endpoint, which shows whether the record is still readable with this key. Second, compare it with recent organization, role or group activities in the Activity Feed. The two checks fit the possible causes: roles and groups can be deleted, and organizations can be unlinked from the parent tree, which leaves a saved `org_uuid`, `role_id` or `group_id` pointing at nothing the key can read.